An operations director evaluating AI tools asks a pointed question: if the assistant can already read the schedule export, why not have it produce the best possible schedule too?

The quote-build skill in Anthropic's Claude for Manufacturing plugin rules that out and explains why. Producing an optimal shop schedule, it says, is a constraint-optimisation problem, and "a language model asked to do it will return a plausible-looking answer that quietly violates constraints". The skill judges such an answer worse than returning nothing, because it looks authoritative. It therefore limits Claude to a load check with visible reasoning: the work a job adds, what is already committed on those work centres, and where the job does not fit. The director can follow each of those steps in the output.